**The `model` key in hill-climbing results**

`model` names the model that produced a row of `results.jsonl`, the per-case results file in the `/claude-api hillclimb` workflow for improving a Claude-powered app against a fixed eval. Take its value from the Claude API response, not from config. The row's `cost_usd` is derived from `model` × `usage`, plus `judge_model` × `judge_usage` when those keys are present, so recording the response's model means a model swap can't carry a stale rate.

```json
{ "model": "claude-opus-5-6",
  "usage": {"input_tokens": 1200, "output_tokens": 480} }
```